# Timeline: one chat, observed through the Compliance API at four moments

This walkthrough follows a claude.ai chat that has an uploaded file (`claude_file_...`), a tool-generated file (`claude_gen_file_...`) and an artifact version (`claude_artifact_version_...`), as seen through Anthropic's Compliance API.

**Moment 1: the chat is intact.** The Get chat messages call returns messages carrying `generated_files` and `artifacts` arrays. While the chat isn't deleted, those arrays are where you confirm a generated file or artifact ID.

**Moment 2: the generated file returns 404, and the chat isn't deleted.** Fetch the messages again. If the file no longer appears in `generated_files`, it might have been deleted on its own.

**Moment 3: the user deletes the chat in claude.ai.** The chat is still listed and readable, now with `deleted_at` populated and no message content. The uploaded file and the artifact usually go with it, apart from some exceptions, and the IDs of deleted items return 404 `not_found_error`. No `claude_file_deleted` activity appears in the Activity Feed for a file removed this way. When a queued generated file or artifact ID returns 404 and its chat has `deleted_at` set or is named by a `claude_chat_deleted` activity, the content is gone and the ID can leave the queue.

**Moment 4: the chat is hard-deleted.** A Compliance API delete call or retention-policy expiry removes a chat outright, and reads return 404 `Chat conversation not found`. The feed records no `claude_chat_deleted` activity for a retention-policy removal, so a quiet feed doesn't mean the chat survives. A queued artifact ID whose chat lookup now returns 404 goes through the chat-not-found fix, which checks the chat ID against recent `claude_chat_created` or `claude_chat_viewed` activities.